Move to Claude, the option that brings a project from the standalone Claude Design site (claude.ai/design) into Claude, is permanent. Anthropic's changelog entry of December 1, 2026 states that a move can't be undone. After the move, the original project becomes read-only, meaning that it can no longer be edited.